**Worked Example: A Booking Agent Built with the Synthflow Connector**

Suppose a user wants an AI voice agent that answers phone calls and takes bookings, and has added the Synthflow connector from the Claude marketplace. The steps below match each part of the job to a tool by its name.

**Step 1: Create the agent.** The tool for this is `create_agent`. It belongs to a group of agent tools that also includes `delete_agent` and `batch_update_agents_by_filter`, neither of which is needed for a first agent.

**Step 2: Choose an action.** The connector can manage five types of voice agent action: bookings, SMS, call transfers, data extraction and custom API calls. This agent needs a booking action, which points to `create_action`.

**Step 3: Connect the action to the agent.** Creating an action and attaching it are separate tools, so the next one is `attach_action_to_agent`. If the user later changes course, `detach_action_from_agent` and `delete_action` are also available.

**Step 4: Set up a simulation.** The connector can run agent simulations, and it has one creation tool for each of two objects: `create_simulation_case` for a case and `create_simulation_suite` for a suite.

**Step 5: Run it.** The tool that executes a suite is `execute_simulation_suite`. Cases and suites that are no longer wanted have their own removal tools, `delete_simulation_case` and `delete_simulation_suite`.

In order, the example uses these six tools:

```
create_agent
create_action
attach_action_to_agent
create_simulation_case
create_simulation_suite
execute_simulation_suite
```